# How to list plugin marketplaces with curl

The Claude Plugins API includes List Plugin Marketplaces, an endpoint that returns the marketplaces Plugins live in, newest first: the organization's own and its members' personal ones.

**1. Confirm that your organization qualifies.** The Plugins API is available to Claude Enterprise organizations only. Claude Platform (Claude Console) organizations cannot use it, and neither can organizations with HIPAA readiness enabled.

**2. Get an accepted key.** The endpoint takes either of these credentials:

- an Admin API key with the `read:plugins` or `read:org_audit` scope
- a Compliance Access Key with the `read:compliance_org_data` scope, which is accepted only while the Compliance API is enabled

Store the key in the `ANTHROPIC_API_KEY` environment variable.

**3. Send the request.** It is a GET to `https://api.anthropic.com/v1/organizations/plugin_marketplaces`, and the minimal form has no request body and no query parameters:

```bash
curl https://api.anthropic.com/v1/organizations/plugin_marketplaces \
    -H 'anthropic-version: 2026-10-21' \
    -H "Authorization: Bearer $ANTHROPIC_API_KEY"
```

**4. Check the two headers.** The `Authorization: Bearer $ANTHROPIC_API_KEY` header carries the credential. The `anthropic-version: 2026-10-21` header is needed here because the call leaves out `anthropic-beta: ce-plugins-2026-09-01`. The endpoint accepts that beta header without requiring it, but any request that omits it must send `anthropic-version`.

This call only reads. Plugin marketplaces are created, connected to a repository and deleted in claude.ai, not through this API.